**`claude --teleport`**

The `--teleport` flag of the Claude Code CLI pulls a cloud session into your terminal so that you can continue it locally. Without an argument it opens an interactive session picker; with a session ID it resumes that session directly.

```bash
claude --teleport
claude --teleport <session-id>
```

`--resume` doesn't replace it: that flag reopens a conversation from this machine's local history and doesn't list cloud sessions. The CLI must be signed in to the same claude.ai account as the cloud session.